# Decision guide: early choices for a new MCP server

Three questions come up at the start of a Model Context Protocol (MCP) server project.

## Which capability fits the need?

| The need | Capability | Meaning |
|---|---|---|
| Let clients read file contents or an API response | Resource | File-like data that clients can read |
| Let the LLM call a function | Tool | A function the LLM can call, with user approval |
| Give users a ready-made starting point for a task | Prompt | A pre-written template for a specific task |

A weather lookup that the LLM should trigger is a tool. The MCP "Build an MCP server" tutorial (docs version 2026-07-28) takes this route with a weather server that offers `get_alerts` and `get_forecast`.

## Does the server have to target Claude for Desktop?

No. MCP servers can connect to any client. The weather example uses Claude for Desktop as its MCP host because that keeps the setup simple, and a developer can also build a client of their own.

## Where may logs go?

The answer depends on whether the server is STDIO-based (standard input and output) or HTTP-based.

- **HTTP-based:** logging to standard output is acceptable, since it leaves HTTP responses unaffected.
- **STDIO-based:** stdout is off limits. Text written there corrupts the JSON-RPC messages and breaks the server. Python developers should leave `print()` out of such a server altogether, because stdout is its default destination.